**What does `map_query_to_reference` actually do to my data between loading the reference and producing results?**

In the scArches guide of the scvi-tools skill (Anthropic's bio-research plugin), that function works on a copy of the query, subsets it to the reference's genes, stores counts in a layer, maps the query, and fine-tunes:

```python
adata_query = adata_query.copy()
adata_query = adata_query[:, reference_model.adata.var_names].copy()
adata_query.layers["counts"] = adata_query.X.copy()

ModelClass.prepare_query_anndata(adata_query, reference_model)
query_model = ModelClass.load_query_data(adata_query, reference_model)

query_model.train(
    max_epochs=max_epochs,
    plan_kwargs={"weight_decay": 0.0}
)
```

`ModelClass` is `scvi.model.SCANVI` when `model_type` is "scanvi" and `scvi.model.SCVI` otherwise. The guide explains the `weight_decay` value of 0.0 as less regularization for fine-tuning.